`$next` is the closure that an Anthropic PHP SDK middleware receives alongside the request. Middleware is code that runs around each HTTP request, and `$next` runs the rest of the middleware chain and sends the request. One call forwards it. Skipping the call lets you return your own response, such as a cached one. Several calls send follow-up requests, such as a custom retry.

```php
use Psr\Http\Message\RequestInterface;
use Psr\Http\Message\ResponseInterface;

$forwardOnce = function (RequestInterface $request, \Closure $next): ResponseInterface {
    return $next($request);
};

$client = new Client(requestOptions: ['middleware' => [$forwardOnce]]);
```